**Unbilled tokens, yet a pricier turn**

Dropped input tokens cost nothing, but the turn on which they are dropped can still be slower and more expensive. That happens when a conversation leaves Claude Fable 5.2 for a model unable to read its thinking blocks, such as Claude Fable 5.1. No error appears: the API discards the unreadable blocks, and the second model works without that reasoning. Three things can cause such a move: a client-side retry, a router switch, or a classifier refusal fallback.